`credential_host_restricted` appears among the HTTP 400 errors in the Claude API beta reference. It points to a network rule set by the organization: the rule either blocks requests to a host named in the request or requires approval for those requests. Its `details` value has the type `BetaCredentialHostRestrictedErrorDetails` and contains:

```json
{"error_code": "credential_host_restricted"}
```